**Send first or stream first in Claude Managed Agents?**

*I planned to send my message to the session and then connect to read the reply, like a normal request and response. Is that the right order?*

Reverse it. With Claude Managed Agents (beta), you open the event stream first, send the user event once the stream is open, and then iterate over events as they arrive. Events are the messages exchanged between your application and the agent. In the Python SDK, with `client` as an `Anthropic()` instance and `session` already created:

```python
with client.beta.sessions.events.stream(session.id) as stream:
    client.beta.sessions.events.send(
        session.id,
        events=[
            {
                "type": "user.message",
                "content": [{"type": "text", "text": "Write a Fibonacci script"}],
            },
        ],
    )

    for event in stream:
        if event.type == "session.status_idle":
            break
```

The `send` call sits inside the `with` block, ahead of the loop, which exits when `session.status_idle` reports the agent has finished.